An ambiguous task can lead Claude Fable 5 to plan more than it needs to, and a brief prompt addition counters this overplanning. The instruction should direct the model to act as soon as it has sufficient information. It should rule out three habits: deriving again what the conversation has established, re-arguing decisions the user made, and narrating in user-facing messages options that will not be pursued. For open choices it should ask for a recommendation in place of an exhaustive survey. The recommended wording ends by stating that thinking blocks are exempt.